A developer automating Claude access for a fleet of weather-alert services has started writing a helper that trades the CI job's signed identity token for an access token and sets a timer to renew it.

With Workload Identity Federation, that helper is unnecessary if the job uses the Claude SDK or the `ant` CLI. Once pointed at the `org:admin` federation rule, the client exchanges the identity token on its first request. Before the resulting access token expires, it reads the identity token again and repeats the exchange.

Only a job that calls the Admin API with curl does this work itself. Such a job exchanges its JWT for a short-lived `org:admin` bearer token, using the same token exchange as any other federated workload, and sends the result in the `authorization: Bearer` header. The developer can delete the helper by choosing the SDK or CLI, or keep it for curl.